**Q: I'm getting two Claude Code messages I've never seen: one about `MEMORY.md` at start-up and one when I resume a chat. What do they mean?**

Both arrived in Claude Code 2.1.354. The first concerns auto memory's `MEMORY.md` file, which has a load limit of 200 lines or 25KB. When the file is over that limit, Claude Code shows a warning at start-up and adds a line to `/status`.

The second appears when you resume a conversation in a terminal while it's still open in the desktop app or in another terminal. Claude Code flags this because the two can't see each other's work.